A multiplayer chess site has a TypeScript web server and a Rust analysis engine, and both ask Claude for game commentary. The maintainers want each to log the identifier that Anthropic support uses to find a call, whether it succeeded or failed.

That identifier is the request ID from the Claude API's `request-id` header, and the two Anthropic SDKs name it differently.

| Need | TypeScript SDK | Rust SDK |
| --- | --- | --- |
| ID on a top-level response object | `_request_id` | `request_id()` |
| ID on an SDK error | `requestID` | `request_id()` |
| Other response headers | `.withResponse()` | `.with_response()` |

TypeScript therefore needs two spellings, one for successes and one for error responses, while Rust uses the same method in both places. Headers such as `anthropic-organization-id` and `anthropic-workspace-id` come through the accessors in the last row.